A recipe-planning app lets its agent keep notes on each household's tastes. The developer is building an activity feed and wants three icons: one for a new note, one for an edit and one for a removal. Her first plan was to compare consecutive copies of the text and guess which had happened.

No guessing is needed in Claude Managed Agents (beta). Notes kept in a memory store, the persistent storage that outlives sessions, produce a memory version for each change. A memory version is an immutable snapshot with a `memver_...` ID, and it carries an `operation` field stating the kind of change. The field takes one of three values: `created`, `modified` or `deleted`. The feed can map each value straight to an icon. `GET /v1/memory_stores/{memory_store_id}/memory_versions` returns the versions and also accepts `operation` as a filter.